Partner overlap, ecosystem relationships and signals of recent partner activity are the three kinds of Crossbeam ecosystem intelligence that can be worked into a structured account brief. Partnership and go-to-market teams using Claude get a brief enriched this way from `ecosystem-informed-account-brief`, one of the six skills packaged in the Crossbeam Skills plugin in the Claude marketplace.